**A completed run is not proof of validated output**

A Claude Agent SDK run can finish normally and still leave the application with no output validated against its schema. The result message reports `subtype: "success"` in that situation, so a check of the subtype alone misses the problem. Code in both SDK languages should handle this outcome as a failure. Detecting it takes a second test: look for `None` in Python, or `undefined` in TypeScript, in the result message's `structured_output`.